Anthropic has no control over which tools a plugin's developers make available, and it cannot verify that such tools will work as intended or stay unchanged. For that reason, users are told to use plugins only from developers they trust. This caution appears on the Claude marketplace listing for Fundraise Up for Donors, the plugin through which an AI assistant finds nonprofits on Fundraise Up and initiates donations.